**Q: A reviewer on anthropic-sdk-typescript told me my hard-coded list of fields "has no tripwire." What does that mean, and where can I see one?**

A tripwire is a test that catches a member missing from a hand-written list of generated fields. The CLAUDE.md in anthropics/anthropic-sdk-typescript counts it a common mistake to hand-list generated fields with no tripwire where a missed member would cause a bug, such as a new field being dropped quietly. A list needs one only in that case.

The existing tripwires are:

- the `Record<keyof …, true>` constants in `tests/api-resources/MessageStream.test.ts`
- the same kind of constants in `tests/api-resources/BetaMessageStream.test.ts`
- `tests/lib/TracksToolInput.test.ts`

`TracksToolInput` is a hand-written union that shadows a generated one and has to be updated when the spec adds a member.